A state-matched reference, in the QuickDesign skill's UGC video pipeline, is an image generated with nano-banana-2 for a segment whose state differs significantly from the source image, such as mouth empty when the source shows it full, or glasses off when it shows them on. It is mandatory whatever the transition style. The skill found empirically that, in its Seedance 2.0 R2V segments, the reference image overrides action-description wording, so visible state breaks otherwise appear at cuts. Pure talking-head segments with no state change reuse the source reference. For borderline cases, the agent asks the user a one-line question in the plan summary before spending credit.